# Architecture decision record: stream for answers, webhooks for state

**Context.** Our service starts Claude Managed Agents sessions, which are long-running interactions. We need to answer the agent's tool calls promptly, and we want a database row that reflects each session's state without a polling loop.

**Decision.** We use both channels. The SSE event stream, which carries most real-time interaction, handles tool calls. Webhooks, which announce major state changes, trigger database updates.

**Rejected option: webhooks alone.** We considered treating `session.status_idled` as the signal for every pending tool call. That event does cover a tool permission approval and a wait for a new user message. With async tools, however, a call can wait for our answer while the session is still `running`, and the webhook might not fire. Those calls have to be answered on the stream as they come in.

**Consequences for the receiver.**

1. A delivery holds the event's `type` and `id` only. The receiver follows up with a `GET` for the object. Deliveries stay small, and a retry cannot overwrite our row with stale data from the payload.
2. Deletion events such as `session.deleted`, `agent.deleted` and `deployment.deleted` skip the `GET`, since the object is gone and the event is final.

**Constraints recorded.** Webhooks are a beta feature on the Claude API and on Claude Platform on AWS, under the header `managed-agents-2026-04-01`. Zero data retention (ZDR) does not apply, except to self-hosted Managed Agents under Legacy ZDR. A session is stateful, and its transcript persists until we delete it.